**Finding an `enabled` or `instructions` change on a Slack channel**

To learn whether the Claude Tag `enabled` setting changed on a Slack channel or workspace, open its `ccr_agent_updated` events in the Activity Feed and search `updated_fields` for `slackbot_version`. An edit to `instructions` is found the same way, under `system_prompt_addendum`. For the guest policy, search for `guest_policy` itself, which is spelled identically as a setting and in the feed. Claude Tag's API is in beta, with Claude Enterprise organizations as its only users.